Scores of 74, 75 and 77 over three prompt rewrites look like progress to the maintainer of a Claude-powered regex explainer. He is drafting a fourth rewrite, though the uncertainty ranges around all three numbers cover one another.

Eval hill-climbing, the repeated improvement of a Claude app against a fixed eval, judges a plateau by those ranges, the intervals, and not by the point estimates. When several consecutive rounds show drifting estimates with overlapping intervals, the score has not moved outside noise, and the climb has likely plateaued even though the numbers appear to rise.

The fourth rewrite should wait. The next round goes to categorizing: a fresh analyzer subagent sorts every remaining failure in the train split (the cases read during iteration) by root cause, such as a fact the model lacked, a grader that disagrees with a correct answer, or a harness error.